**I heard Claude Code has an experimental setting where Claude scripts its tool calls in JavaScript. I'd love to play with it. How do I switch it on?**

That feature is Code Mode, and it is off until you opt in. To try it, set this:

```
CLAUDE_CODE_EXPERIMENTAL_CODE_MODE=1
```

Then run `claude` on version 2.1.323 or later. Those two steps aren't the full list of conditions, so check the Code Mode docs, which list other requirements. If you reach Claude through a cloud provider such as Amazon Bedrock, the minimum is higher, at version 2.1.331. Anthropic describes Code Mode as experimental and says that it may change or be removed in any release.